When an environment on the Claude platform should be removed, the request names it by ID in the URL and uses the HTTP DELETE method. What comes back from that call is a confirmation that the deletion happened. The beta Environments API calls this operation Delete Environment and serves it at the path shown below.

```
DELETE /v1/environments/{environment_id}
```